Following a colleague's instructions, a logistics coordinator named Arjun looks for a choice between two modes in Claude's message box. He sees neither option and assumes that he can't hand off longer tasks.

A message box without "Chat" and "Cowork" options means that Arjun has the new Claude experience. Claude Cowork is the paid-plan feature for handing off complex, multi-step tasks without a terminal. In the new experience, what Cowork does is available from any conversation, and tasks run in the cloud. Arjun can simply describe his task in a conversation.

One condition remains. Tasks that use files or apps on his computer need Claude Desktop open. If he asks Claude to organize the shipping spreadsheets stored on his laptop, he has to keep the Claude Desktop app open for that work.